**Q: For Claude's agents to call an MCP server on my private network, I assume I have to open an inbound firewall port or give the server a public URL?**

Neither is needed with MCP tunnels, which Anthropic announced in research preview on the Claude Platform at Code w/ Claude London 2026. They let agents reach Model Context Protocol (MCP) servers inside a private network without exposing those servers to the public internet. You deploy a lightweight gateway that makes a single outbound connection. As Anthropic describes it, there are no inbound firewall rules and no public endpoints, and traffic is encrypted end to end.